Priya, a freelance data analyst, writes reports in claude.ai, scripts in Claude Code, and checks things from her phone on the train. She keeps a spreadsheet with a column for each app, planning to note which outside services each one can be linked to, on the assumption that every Claude product has its own list of integrations.

The spreadsheet isn't needed, because the Connectors Directory is one catalog. It lists MCP servers, which Claude calls connectors, and the same catalog serves claude.ai, Claude Desktop, Claude Mobile, Claude Code, and Cowork. The listings Priya browses work across all five products, so she doesn't have to hunt for a separate phone or terminal catalog. To look through it for her own account, she opens claude.ai/customize/connectors.